**What meeting states should my status handler cover, and how do I find out why a join failed? This is for the Zoom Windows Meeting SDK.**

The `onMeetingStatusChanged(MeetingStatus status, int iResult)` example in the Zoom plugin's Windows Meeting SDK guide switches on seven values: `MEETING_STATUS_IDLE`, `MEETING_STATUS_CONNECTING`, `MEETING_STATUS_WAITINGFORHOST`, `MEETING_STATUS_INMEETING`, `MEETING_STATUS_DISCONNECTING`, `MEETING_STATUS_ENDED` and `MEETING_STATUS_FAILED`. Each case logs a message. For a failure, the example prints the second argument, `iResult`, as the error code:

```cpp
case MEETING_STATUS_FAILED:
    std::cerr << "[MEETING] FAILED - Error: " << iResult << std::endl;
    break;
```

It also sets its `g_inMeeting` flag to true on `MEETING_STATUS_INMEETING` and back to false on `MEETING_STATUS_ENDED`.